**Should the org ID I use for a Claude CMEK key include the `org_` part? And where do I look it up?**

Leave the prefix off. For customer-managed encryption keys (CMEK) with Google Cloud KMS, the Anthropic organization ID means the UUID alone, without `org_`.

There are two places to copy it from. In the Claude Console, open the Organization page in settings at `https://platform.claude.com/settings/organization`. In claude.ai, go to **Organization settings** and open the **Organization and access** page.

The person who creates the Cloud KMS key needs this value, because the key is labeled with the ID in lowercase. If that person works only in Google Cloud, copy the UUID for them before they begin.